**Weekend prototype, and I really don't feel like implementing file commands myself. Plain files on my laptop are fine for Claude's memory. What do I import?**

Use `BetaLocalFilesystemMemoryTool`, a finished local-filesystem implementation of Claude's memory tool that comes with the Python and TypeScript SDKs. In Python it lives in `anthropic.tools`, and the `base_path` argument names the directory where the memory files are stored:

```python
from anthropic.tools import BetaLocalFilesystemMemoryTool

memory = BetaLocalFilesystemMemoryTool(base_path="./memory")
```

Hand that object to `client.beta.messages.tool_runner` in its `tools` list, and you have no handler to write. The tool runner is part of the SDK's beta namespace, but the memory tool itself doesn't call for a beta header.